**The JSON-RPC message family in MCP 2026-07-28**

The Model Context Protocol (MCP) schema for protocol version 2026-07-28 defines its wire messages as JSON-RPC objects, and one umbrella type names them all. `JSONRPCMessage` covers any valid JSON-RPC object that can be decoded off the wire or encoded to be sent. In the schema's TypeScript notation it is a union of three kinds:

```ts
type JSONRPCMessage = JSONRPCRequest | JSONRPCNotification | JSONRPCResponse;
```

A request is a message whose sender expects an answer. It names a `method`, may carry a `params` object, and includes an `id` of type `RequestId`:

```ts
interface JSONRPCRequest {
  method: string;
  params?: { [key: string]: any };
  jsonrpc: "2.0";
  id: RequestId;
}
```

A notification looks almost the same but expects no response. It keeps `method`, the optional `params` and the fixed `jsonrpc: "2.0"` marker, and it drops `id`:

```ts
interface JSONRPCNotification {
  method: string;
  params?: { [key: string]: any };
  jsonrpc: "2.0";
}
```

The third member, `JSONRPCResponse`, is the reply to a request. It contains either the result or the error, so it is itself a union of two shapes:

```ts
type JSONRPCResponse = JSONRPCResultResponse | JSONRPCErrorResponse;
```

Expanding the nested union gives four concrete shapes: request, notification, result response and error response. Requests and notifications both carry `method`, and the `id` field is what separates them. In both, `params` can be left out entirely, and when present its keys are strings and its values may be of any type.